An IT helpdesk automation product sends its Claude traffic through a Microsoft Foundry deployment hosted on Anthropic. A customer wants an Anthropic program to apply through the product, so the developer tries to generate the Verification Portal link against the same Foundry setup used for everything else.

Microsoft Foundry does not offer `POST /v1/user_profiles/{id}/action_urls`, the endpoint that creates an enrollment link for a user profile. A user profile is the record that identifies one end customer's traffic, and the link lets that customer connect it to its own Anthropic organization.

For a Microsoft Foundry deployment hosted on Anthropic, the link has to come from the Claude API organization in which the user profile was created. The developer makes the call from that organization, with `action.type` set to `enroll_end_user`, and passes the returned `url` to the customer.